Sessions in Claude Desktop's Code tab get their long, idle conversations summarized when they run on the user's own machine or over SSH. The VS Code extension does the same thing. The Claude changelog entry titled "Long idle conversations get summarized in VS Code and the desktop app" names the mechanism behind both as idle compaction, which acts on conversations of 200K tokens or more after about an hour without activity.